**Same multiagent config on every platform, Bedrock included?**

No, Amazon Bedrock differs. There, the Claude Managed Agents `multiagent` field takes only the older `coordinator` type, and advisor models are not available:

```json
{"type": "coordinator", "agents": ["agent_abc123"]}
```

That type delegates only to its listed agents and can't start workflow runs. On other platforms you can use `multiagent_20261001`, which needs the `managed-agents-2026-04-01` beta header. The SDK sets that header automatically on all `client.beta.agents.*` and `client.beta.sessions.*` calls, and multiagent requires no additional one. If the API rejects the `multiagent_20261001` type, read and report the error it returns, and leave the beta headers your code sends unchanged.